Two small tickets land on the desk of a developer at a vinyl-record subscription club. One asks for the new warehouse's network addresses to be permitted for the Claude Console organization. The other asks for a script that switches the Compliance API on or off. Neither touches membership, so the developer reaches for the usual API key.

The Admin API treats both as sensitive actions anyway, because they affect how the organization is protected or monitored:

```text
POST /v1/organizations/ip_allowlist
POST /v1/organizations/compliance_settings
```

The first request replaces the IP allowlist, and the second turns the Compliance API on or off. By default, each needs an access token with the `org:admin` scope. An API key receives a 403 with `api_key_sensitive_actions_disabled` unless an admin has turned on **Allow API keys to perform sensitive actions** on the Security page in the Claude Console.